Kenji wrote a rule with a long warning message, several paragraphs in all. In the overview of his rules only the beginning of that message shows, and he wonders what information gets pulled from each file.

The `/hookify:list` command of the hookify plugin, in Anthropic's claude-plugins-official repository, gives Claude the same procedure for every rule file it finds. Claude reads the file with the Read tool and extracts four fields from the frontmatter, the YAML block at the top: `name`, `enabled`, `event` and `pattern`. It also takes a message preview, defined as the first 100 characters of the message.

The short text Kenji sees is that preview. His whole message remains in the rule's `.local.md` file in the `.claude` directory.